The wrong input list was submitted, and the batch is no longer wanted. With the Claude Message Batches API, a Python program can halt it in one call, given the ID from the object that `client.messages.batches.create()` returned. Reading `processing_status` on the response gives `"canceling"`. The SDK method that does this is `client.messages.batches.cancel()`.

```python
message_batch = client.messages.batches.create(requests=requests)

cancelled = client.messages.batches.cancel(message_batch.id)
print(cancelled.processing_status)  # "canceling"
```